Monthly API credits on a Claude Team plan come to $260 a month for a team with three Standard seats and two Premium seats. If that team adds one more Premium seat, the next cycle's credits rise to $360. The credits are for the Claude API, are pooled into one balance for all seats, and are capped at $500 a month.